Fatima mounts a key from a Kubernetes Secret at `/etc/agent-proxy/agent-proxy-key`, and the `doctor` command rejects it.

She is deploying the self-hosted Agent Proxy (public beta) for her team's Claude Code runners, and that path is the problem. The proxy's `doctor` command refuses a Secret volume's linked files at `/etc/agent-proxy/agent-proxy-key`. In a pod, the Secret that holds the Agent Proxy key must be mounted at a different path, and the `SELF_HOSTED_AGENT_PROXY_KEY_FILE` environment variable must point to the key file.

Anthropic's example Deployment mounts the key's volume at `/etc/agent-proxy-key`:

```yaml
env:
  - name: SELF_HOSTED_AGENT_PROXY_KEY_FILE
    value: /etc/agent-proxy-key/agent-proxy-key
volumeMounts:
  - name: key
    mountPath: /etc/agent-proxy-key
    readOnly: true
```

Fatima moves the mount and sets the variable. She keeps the key in a Secret of its own, apart from the interception CA and the TLS files.